**Q: Are there real numbers on how much programmatic tool calling saves?**

A Claude Academy demo recorded in September 2026 ran one question both ways on `claude-sonnet-5` with the same tools. The question asked which of 40 engineers at a fictional consultancy were under 70% utilization, and each run made 41 tool calls.

The classic loop, with one tool call per response, took 42 requests, 1,124,799 input tokens and $2.29 in tokens. Programmatic tool calling, where Claude writes a script that calls the tools and reads only its printout, took 3 requests, 28,486 input tokens and $0.0667.

Those costs used prices as of September 2026. Code execution time is billed separately from tokens, and results may differ on newer models.